Three request parts, `system`, `tools` and the messages already sent, should stay fixed for the remainder of a Claude Messages API conversation. The `system` field is the system prompt. The risk in editing any of them involves `thinking` blocks, which come from a response's `content` array and are sent back on later turns. On a model with preserved thinking, returning those blocks after such an edit can produce a 400 error. Later turns extend the conversation by adding messages to the end.